**Where a TypeScript MCP server's built code should go**

Working JavaScript from the build script belongs in `dist/`, and the file `dist/index.js` should be set as the main entry point. Alongside those two, `package.json` needs to list every necessary dependency. All three are project configuration requirements for a Model Context Protocol (MCP) server in the checklist of the Node/TypeScript MCP Server Implementation Guide, which is part of the mcp-builder skill in anthropics/skills. The guide is specific to v1 of `@modelcontextprotocol/sdk` and points new servers to its v2 counterpart.